"Your floor plan is being checked against the load calculations" is the last thing that users of an architecture assistant ever hear. The check finishes minutes later, but the Python program has already exited. Its loop reads:

```python
while stop_reason == "tool_use":
    ...
```

The assistant uses async tools on the Claude Messages API with `claude-sonnet-5-6`: it answers the slow call with a `tool_result` whose `status` is `"running"` and sends the outcome later. While such a call runs, Claude may say something to the user and end its turn without calling a tool. That is normal and doesn't end the work. The loop must not stop there, whether it has the form above or tests for `end_turn`. When a call is still running, the loop waits for the result and sends it in a new `user` message, as another `tool_result` for the same call.